Giving a Claude Managed Agents session a local CSV begins with obtaining a file ID for it. In PHP, the file is opened for reading with `fopen()`, wrapped together with the content type `text/csv`, and uploaded, after which `$file->id` identifies it. The wrapper comes from `Anthropic\Core\FileParam` through `fromResource()`. Session methods live under `$client->beta`, while the upload call is `$client->files->upload()`.

```php
use Anthropic\Core\FileParam;

$file = $client->files->upload(
    file: FileParam::fromResource(fopen('data.csv', 'r'), contentType: 'text/csv'),
);
```